An agent loop that runs for many turns on the Claude Messages API sends a growing payload: each request re-uploads everything said so far, and the API repeats validation and tokenization over the full history. The remedy is to have the server hold the conversation so that most of this work touches only the newest turn. Requests become smaller, and time to first token stays lower and more stable as the history grows. The beta feature that does this is message threads.